An inspection tool at a wind farm operator can return a turbine's full sensor history in one call, and a developer wants an agent to use it for fault reports. The tool is exposed through a Model Context Protocol (MCP) server, which gives agents tools for working in other systems, and the agent runs on self-hosted Claude Managed Agents.

Size is the constraint to design around. The self-hosted server refuses any MCP response larger than 8 MiB, and the agent's model gets an error in place of the data. A year of readings could cross that line, so the developer changes the tool to accept a date range and return one week per call. Responses under the limit are accepted, although a long one is shortened and the model might see only part of it. Access to self-hosted Claude Managed Agents is requested through the Anthropic account team.